The success criteria for Task 2 (Financial Modeling) of the initiating-coverage skill, in Anthropic's GitHub repository anthropics/financial-services, describe a successful Excel financial model in ten points. Four of them say that the model should be fully dynamic, so that changing an assumption updates the model; balance properly in both the balance sheet and cash flows; be auditable and easy to follow; and support valuation analysis with proper free cash flow (FCF) calculations.